**Annotated transcript: four messages in a test-fixing loop**

An agentic loop alternates between tool calls from Claude and tool results from the application. This Claude Messages API `messages` array, for Claude Opus 5.6, includes a mid-conversation system message, meaning a `role: "system"` entry within the history.

```json
[
  { "role": "user", "content": "Run the test suite and fix any failures." },
  {
    "role": "assistant",
    "content": [{ "type": "tool_use", "id": "toolu_01", "name": "run_tests", "input": {} }]
  },
  {
    "role": "user",
    "content": [
      { "type": "tool_result", "tool_use_id": "toolu_01", "content": "12 passed, 0 failed" }
    ]
  },
  {
    "role": "system",
    "content": "The user sent the following message while you were working: bump the version number too."
  }
]
```

**Messages 1 and 2.** The user asks, and Claude calls `run_tests`. A system message with content placed directly after this `tool_use` block, ahead of its result, draws a 400 error.

**Message 3.** The result answers `toolu_01`. It holds nothing but a `tool_result` block, yet it qualifies as a `user` turn, which opens the slot before Claude's next turn.

**Message 4.** The application forwards what the end user typed during the test run, and the turn does not have to restart. The first words matter: Claude Opus 5.6 might ignore text that arrives with no introduction. The user's words get the opener shown here, while text from the application gets "This app received the following while you were working."

Two limits apply to message 4. It may carry input from this conversation's end user, but test output, retrieved documents and other third-party content remain in `tool_result` blocks. Claude Sonnet 5.5 and Claude Haiku 5.5 are also excluded from this relay pattern. On those models, the user's words go in a `text` block after the last `tool_result` of message 3.